The head of legal at a fitness app knows that her executives are bold about pricing tests and cautious elsewhere. She wants a review tool that doesn't treat every finding as a reason to stop a release.

The risk-appetite questions in the `cold-start-interview` skill of Anthropic's product-legal plugin (anthropics/claude-for-legal) capture this. They ask where leadership sits on product-launch risk on a "conservative / middle / aggressive" scale and whether any category differs; the skill's example is aggressive on pricing experiments and conservative on anything children-touching. They also ask whether the posture is "move fast and defend later" or "get it right before we ship," and whether it varies by product area. Her answers feed `/launch-review` and `/is-this-a-problem`, setting what counts at her company as a P0 blocker (something that stops a launch) versus an FYI.